**Which signature messages stop an offline Claude Desktop install**

A revoked or expired key ends the install, while a warning about a key that isn't certified with a trusted signature is safe to ignore. One success line isn't enough to continue. The output must contain `Good signature from "Anthropic Claude Code Release Signing <security@anthropic.com>"` and also `asserted signer '31DDDE24DDFAB679F42D7BD2BAA929FF1A7ECACE'`. These messages come from `gpg` when it verifies the offline Linux `.deb` of Claude Desktop on third-party (3P) against Anthropic's imported signing key:

```bash
gpg --assert-signer 31DDDE24DDFAB679F42D7BD2BAA929FF1A7ECACE \
  --verify claude-desktop-offline.deb.asc claude-desktop-offline.deb
```